A lawyer who spots a regulatory development in a newsletter, reads it in a legal news service or gets it from outside counsel can still check it against internal policies without subscribing to any feed. Pasting the text in is enough to have it compared with the policy library and to have any resulting gaps tracked. Anthropic's regulatory-legal plugin, in the claude-for-legal repository, calls this the manual entry fallback, and `/regulatory-legal:cold-start-interview` notes it as enabled in the plugin's config.